**Q: I tried guessing the artifact name for Claude's Java library and got nowhere. Is it in a special repository?**

No special repository is involved, because the Anthropic Java SDK comes from Maven Central. Its groupId is `com.anthropic` and its artifactId is `anthropic-java`. In Gradle's `build.gradle.kts`, declare the repository and the dependency:

```kotlin
repositories {
    mavenCentral()
}

dependencies {
    implementation("com.anthropic:anthropic-java:3.27.0")
}
```

Maven's `pom.xml` takes the same coordinates as a `<dependency>` element:

```xml
<dependency>
  <groupId>com.anthropic</groupId>
  <artifactId>anthropic-java</artifactId>
  <version>3.27.0</version>
</dependency>
```

Treat 3.27.0 as the version that the Claude API quickstart shows. The current version is listed on Maven Central under `com.anthropic/anthropic-java`, so look it up there when you write your build file.